Costs that stay flat after caching is switched on can point to a prompt that is too short. The Claude API accepts such a request, skips caching and raises nothing, so error handling never catches the problem. Growing an often-repeated prompt up to the model's threshold can lower total spend, since reading from the cache is far cheaper than sending uncached input. To confirm the diagnosis, look for zero tokens written and zero tokens read in the response usage, which are the fields `cache_creation_input_tokens` and `cache_read_input_tokens`.